# Code review: a shared beta header ahead of a rollback to 0.17

An operator is rolling a self-hosted Claude Managed Agents deployment back to release 0.17. The deployment uses workload authorization grants (WAG), the beta feature in which the server gets an OAuth access token for each agent that calls a protected MCP server. A team's bash scripts add this header to every cURL request:

```bash
-H "anthropic-beta: managed-agents-2026-04-01,self-hosted-2026-12-01"
```

The pull request leaves the header unchanged. It also adds a cleanup step that deletes a `wag` credential whenever an error message says to.

**Comment 1: the header.** Remove `self-hosted-2026-12-01` before these clients talk to the old release. A 0.17 or earlier release refuses that beta on environment requests and on skill requests. In the setup that gives an agent access, only the request that adds the `wag` credential needs it.

**Comment 2: the cleanup step.** Please drop it. Before the rollback, the operator saves the API's record of each active `wag` credential. Every credential in that saved set stays where it is, and so does its vault, even when an error says to delete the credential.

**Comment 3: the server side.** The client fix alone won't get the deployment running. Grants don't exist in 0.17 or earlier, so the server can't start until `agent_identity.wag` is no longer set. If the target changes to a later release, check a second setting: a release that lacks `client_id` under `agent_identity.wag` can't start when `client_id` is set.

**Verdict:** changes requested on the header and the cleanup step, with the server setting flagged for the operator.